**Is Python the only language for Agent Skill scripts?**

*A coworker told me the code bundled with a skill has to be Python. We mostly write Bash. Is that a dead end?*

Your coworker is mistaken about the format. An Agent Skill can include an optional `scripts/` directory containing executable code for the agent to run, and the Agent Skills specification does not limit that code to one language. Python, Bash and JavaScript are all common choices. The condition to watch is that language support depends on the agent implementation, meaning the particular agent that loads and runs the skill. Before you commit to Bash, confirm that the agent you are targeting supports it, since another implementation may support a different set of languages.